**How do I list everyone in one organization?**

*First time with the Compliance API. I have an organization's UUID and want names and emails.*

Call List organization users, `GET /v1/compliance/organizations/{org_uuid}/users`, in the Claude Compliance API. Your Compliance Access Key needs the `read:compliance_user_data` scope.

```bash
curl --fail-with-body -sS -G \
  "https://api.anthropic.com/v1/compliance/organizations/91012d09-e48b-438e-a489-1bebfd8fa6f9/users" \
  -H "x-api-key: $ANTHROPIC_COMPLIANCE_ACCESS_KEY" \
  -H "anthropic-version: 2026-10-21" \
  --data-urlencode "limit=500"
```

The result is a paginated list for that one organization, controlled by the `limit` and `page` query parameters. Users are ordered by the date they joined the organization, earliest first. Every record contains `id`, `full_name`, `email`, `organization_role`, and `created_at`.